A teacher spots a typo in problem 3 of a finished worksheet and asks Claude to fix it. An ed-tech developer watching the session wonders whether the quickest route is to patch the Word file or to read the rendering code first.

The `k12-lesson-plan-creation` skill (anthropics/k12-teacher-skills) rules out both on its Word path. It tells Claude never to write layout code and never to edit a generated document directly. Every change goes into `lesson.json`, the file all the lesson's documents are made from, and is then re-rendered, a step the skill describes as instant. The typo gets corrected there.

The skill also tells Claude not to open, cat, head or grep the renderer scripts, meaning everything in `scripts/`. Its reason is that their behavior is fully specified by `rendering/docx.md`, so reading the script source adds nothing to the instructions.